**A colleague told me that apps made with Lovable were only getting around 60 million sessions a month when their CTO spoke at Code with Claude. Does that sound right to you?**

That figure is too low by a factor of ten. The description of Fabian Hedin's Code with Claude session, "How Lovable vibecodes production software at scale", said that software built on Lovable was serving 600M+ monthly sessions, meaning more than 600 million. The number counts sessions on the software people built on Lovable, and it reflects the time of the session. Hedin, Lovable's Cofounder and CTO, spoke about running Claude reliably at consumer scale.